An online bookshop generates reading recommendations with Claude Managed Agents. Its web page shows the text appearing word by word, while a nightly job saves the finished blurbs to the catalog. The developer wonders whether that job must also stitch fragments together to avoid saving half a blurb.

It does not need to. The word-by-word display uses live previews, the `event_start` and `event_delta` events that carry text while the model is still generating. Those fragments are only a display aid. The buffered `agent.message` event, emitted once the model request finishes, is always the authoritative record, and a client that ignores previews still gets a complete, correct stream.

The catalog job should read `agent.message` and nothing else. Saving accumulated fragments would be the riskier choice, because the server may shed deltas under load, while the buffered message still arrives whole.